A game studio has Claude click through its level editor to check menus after each build. The prototype used Claude Opus 4.6 on the Claude API, and the studio now wants to move it to Amazon Bedrock, the offering distinct from Amazon Bedrock (bedrock-runtime).

Clicking through the editor depends on the computer use tool, which gives Claude screenshot, mouse and keyboard control through the Messages API. On Amazon Bedrock its beta list has just two models, Claude Opus 4.7 and Claude Haiku 4.5, so Claude Opus 4.6 is not listed and the studio needs another choice.

Ten models have the tool available on Amazon Bedrock: Claude Fable 5.1, Claude Mythos 5.1, Claude Fable 5, Claude Mythos 5, Claude Opus 5.5, Claude Opus 5, Claude Opus 4.8, Claude Sonnet 5.5, Claude Sonnet 5 and Claude Haiku 5.5.